An IT administrator at a logistics firm hears that engineers want Discord messages flowing into their Claude Code sessions. He wants one switch for the whole capability and a separate list of approved integrations, neither of which a developer can change locally.

The capability is Claude Code channels (research preview), MCP servers that push events into running sessions. Two managed settings, which users cannot override, control it. `channelsEnabled` is the master switch: it must be `true` for any channel to deliver messages, and when off it blocks all channels, including the development flag `--dangerously-load-development-channels`. `allowedChannelPlugins` decides which plugins can register once channels are enabled, and it replaces the Anthropic-maintained list when set.

```json
{
  "channelsEnabled": true,
  "allowedChannelPlugins": [
    { "marketplace": "claude-plugins-official", "plugin": "discord" }
  ]
}
```

Users still opt in per session with `--channels`.